"Printability check passed" appeared in Claude's reply at a 3D-printing shop, yet the check still had six minutes to go. The developer traced the phrase to a customer's order notes, which a separate lookup tool had returned.

The shop's assistant, on `claude-opus-5-6`, uses async tools on the Claude Messages API: the application answers the slow check with a `tool_result` whose `status` is `"running"` and sends the outcome later, while Claude goes on calling other tools. During that time, text in another tool's output can look like the running call's result, and Claude sometimes treats it as the real one. The API can't prevent this, so the application has to plan for it.

For the shop, planning means that the code starting a print refuses until the shop's own records, filled by the checking system itself, show a pass.